Players of a city-building game attach screenshots to their help requests, and the studio's Rust support service forwards them to Claude. A developer has started a helper that converts each file into a long text string, and plans another for the PDF player guide.

Neither helper is needed. Anthropic's Rust SDK (in beta) does the base64 encoding of images and PDFs itself, starting from raw bytes. An image goes through `ImageBlockParam::from_bytes` with its media type, and can share a user turn with text:

```rust
let turn = MessageParam::user([
    ImageBlockParam::from_bytes(bytes, Base64ImageSourceMediaType::Png).into(),
    ContentBlockParam::text("Why is this road not connecting?"),
]);
```

Here `bytes` holds a PNG screenshot. For the guide, `DocumentBlockParam::from_pdf_bytes(bytes)` builds the block from the PDF's bytes.